A writing tool shows Claude Fable 5.1 output as it arrives and wants its prompt cache entry to survive the user's breaks. Copying the last request and adding `max_tokens: 0` won't be accepted, since the Claude API rejects that value together with `stream: true`. Sending this one refresh unstreamed solves the problem and loses nothing, because the delivery method isn't among the things that make up the cached prefix. The same holds on Claude Fable 5.2. The rule for such a keep-alive request is to leave `stream` off.